**Model catalog location for Claude Desktop (Claude for Government)**

Anthropic's published model catalog holds model names, descriptions and effort options. Claude for Government release 2026.09.15.1 changed where Claude Desktop looks for it. Starting with the first Claude Desktop release that supports the setting, the app asks the Claude for Government host for the catalog instead of `downloads.claude.ai`. When the host has no copy, the app keeps using the catalog it already has.